Drafting an onboarding guide for a drone-photography booking assistant, a team lead needs to explain the safety-related records: what they are called, who looks at them, and whether customer chats appear inside them.

Enterprise Frontier Safeguards (EFS), in beta, groups these records in a data category named Safety Correspondence. It is one of three categories that can go into customer-owned storage, a bucket in the customer's own cloud account. Safety Correspondence covers Safety Cases, Safety Notices, and the Safety Case Responses that come from the customer. It never contains prompts and responses.

Reviewing Safety Cases falls to the customer's own team, so the guide should name who does it. For conversation text, the guide should point elsewhere: a Transcript is the readable copy of a prompt and response, and Sealed Safety Data holds them encrypted in Anthropic's format.